**Q: Mid-conversation, we rewrite our system prompt and sometimes switch Claude models. Does Claude still build on its reasoning from previous turns?**

Not under preserved thinking if the system prompt was rewritten. Preserved thinking is the Claude Platform rule for reusing thinking blocks, the blocks in which Claude reasons before it answers. Blocks from earlier turns are used only when two conditions both hold: the current model can read them, and nothing before them has changed. That covers the system prompt, the tools and earlier messages. After a model switch, reuse therefore also depends on whether the new model can read the blocks.

On-demand compaction, the Messages API feature that replaces earlier messages with a summary, is a special case. On models with preserved thinking, thinking blocks in the turns you keep after it can stay valid, though only under stated conditions.